**Same tree size as yesterday, but our latest Access Transparency checkpoint now has a signature from a different key. Could that be normal?**

It can be, if today is a switch date. When a new key replaces the ECDSA key of Anthropic's transparency log (beta), two things happen that day to checkpoints, the signed commitments to each log's contents. Anthropic starts signing with the new key, and it reissues every organization's latest checkpoint under that key, including for logs that have not grown.

So an idle log still gets a freshly signed checkpoint. Confirm that the new key appears in Anthropic's published key fingerprints table, because an unlisted key is not legitimate. On the same date, Anthropic also publishes the `axt-verify` release that carries the new key.